# Exercise: find the flaw in this isolation plan

**Setting.** A retailer uses Claude Managed Agents (beta) on Claude Models on Google Cloud (Anthropic managed), where Google Cloud IAM controls access. It proposes this layout inside a single Google Cloud project:

| Workspace | Workload | Vault (credential store) holds |
| --- | --- | --- |
| `experiments` | Prototype agents built by interns | Test keys |
| `fulfillment` | Agent that changes live orders | Order system key |

The plan adds two claims:

1. "Interns get an IAM role for `experiments`, so `fulfillment` is out of their reach."
2. "If a prototype goes wrong, we revoke its owner's Google Cloud access."

Identify what is wrong with each claim, then propose a fix.

**Solution to claim 1.** An IAM role applies to every workspace in the project. The role given for `experiments` therefore applies to `fulfillment` too, and that workspace holds the higher-trust vault. Placing the vault in a sibling workspace does not separate it.

The fix is to draw the line at the project. One Google Cloud project holds the prototypes and the test-key vault, and another holds the order agent and its vault. Both kinds of resource have to be split this way: moving the order agent while leaving its vault behind would keep the order system key in the interns' project.

**Solution to claim 2.** Revoking access stops neither a session that is already running nor a scheduled deployment. The plan needs the Managed Agents stop controls instead, starting with a `user.interrupt` event for the session and a pause or archive for the deployment.

The two claims correspond to the two IAM pitfalls on this platform: roles are project-wide, and revocation does not end work in progress.